An office manager at a small private company, who has no law degree, is asked to prepare the paperwork appointing a new treasurer so the directors can sign without meeting. She uses the `/written-consent` skill in the corporate-legal plugin of Anthropic's claude-for-legal GitHub repository, which drafts unanimous written consents of a board or committee.

Before any output, the skill has a checkpoint called the consequential-action gate (Step 4.5). It tells Claude to read `## Who's using this` in `~/.claude/plugins/config/claude-for-legal/corporate-legal/CLAUDE.md`. If the Role recorded there is Non-lawyer, Claude is to ask whether she has reviewed the consent with an attorney.

The skill gives its reason directly: "Executing a written consent has legal consequences — it binds the entity and becomes a corporate record." If she answers yes, the work proceeds. If she answers no, she receives a brief to bring to an attorney.